A sales director reads that a part's cost has been steady across five orders, then remembers a sixth that his own customer placed. He wants counts he can check.

Claude for Manufacturing's quote-build skill tells Claude to count the history in code. How many orders there were, how many for this customer, how many closed work orders, and across what dates are each a filter run over the data. Each count goes into the figures block, defined in the plugin's `shared/computed-figures.md`, together with the filter that produced it.

The skill's reason describes his complaint almost exactly: "Consistent across five orders" written from memory misses the sixth, and the one missed tends to be the customer's own. With the filter recorded beside each count, the director can see which records a number was drawn from.